**Questions and answers on humans, agents and approvals at Anthropic**

The answers follow "How Anthropic secures its AI-native software development lifecycle," published July 21, 2026 by Anthropic Deputy CISO Jason Clinton.

**How much did output grow?**
Per quarter, the average Anthropic software engineer was shipping 8x the code shipped from 2021 to 2025, Clinton reported. He invoked Amdahl's Law to explain that reviews, monitoring and other security processes would become bottlenecks unless they scaled too.

**Who writes and merges the code?**
Claude was the author of about 80% of merged code, and Anthropic's internal version of Claude Tag handled merging for more than half of all code.

**What do human engineers do?**
They direct, set intent and own final approval.

**Can a team approve its own project?**
Under one condition, yes. In the project security review (PSR), the planning-stage check, teams may approve their own project if Claude deems the launch low enough risk. The security team permitted this only once it had gained confidence that Claude assessed risk accurately.

**What do security agents need at the planning stage?**
Clinton's enduring principle is "Connect security agents to organizational context." With planning compressed, he finds it much more effective to bring agents to chat threads, prior reviews and the codebase than to force detailed documentation at stages that may no longer require it. Under either approach, agents need context from outside the code.

**Where is the hard code review gate?**
Anthropic placed it at the test/CI stage. Some customers instead pair the `/security-review` command with a PreToolUse hook, turning that step into a harder gate, and Clinton regards that as effective too.